A developer of a language-tutoring app adds a startup call that loads the lesson instructions into the cache before students arrive. The monitoring dashboard flags the reply as a failure because it holds no text, and finance asks why an empty answer cost money.

Both observations are normal for a prompt cache pre-warm on the Claude API, which is a request sent with `max_tokens: 0`. It returns immediately with:

- `content: []`, since no reply is generated
- `stop_reason: "max_tokens"`
- a populated `usage` block

Zero output tokens are billed. The request does write the prefix marked by `cache_control`, and the normal cache-write charge applies to the tokens reported in `cache_creation_input_tokens`. The tutoring app's monitor should accept empty content for this call, and the charge that finance sees is the cost of writing the lesson instructions to the cache.